# Cheat sheet: three Python calls for Claude Tag settings in Slack

Claude Tag settings decide whether Claude is on in Slack and how it behaves there. The Claude Tag API that changes them is in beta (header `experimental-claude-tag-2026-10-21`) and is open to Claude Enterprise organizations only. The Anthropic Python SDK groups these calls under `client.beta.organization.claude_tag`.

| Method | You pass | Purpose |
|---|---|---|
| `slack_channels.list` | Slack's own workspace and channel IDs as filters | Find a channel's `slch_` ID |
| `slack_channels.update` | An `slch_` ID, then a `settings` dictionary | Change one channel |
| `slack_workspaces.update` | An `slws_` ID, then a `settings` dictionary | Change a workspace |

Keys in `settings` include `enabled`, `instructions` and `guest_policy`.

**Finding a channel.** Put an Enterprise Admin API key in `ANTHROPIC_API_KEY` before running the code.

```python
import anthropic

client = anthropic.Anthropic()

page = client.beta.organization.claude_tag.slack_channels.list(
    slack_workspace_id="T01ABCD2EFG",
    slack_channel_id="C05HJKL6MNP",
)

for channel in page.data:
    print(channel.id)
```

Save the printed ID, which begins with `slch_`, because later updates are addressed to it.

**Turning Claude off in that channel.**

```python
channel = client.beta.organization.claude_tag.slack_channels.update(
    "slch_011CZkZmRt4vNq8sHbYw2KdX",
    settings={"enabled": False},
)

print(channel.settings.enabled)
```

Only `enabled` changes, and the channel's remaining settings stay as they were. The C# and Go SDKs call the field `Enabled`. What comes back is the channel with its stored settings, and inherited values are absent from it.

**Changing many channels at once.** Send the setting to the workspace through `slack_workspaces.update`, using the `slws_` ID that List Slack Workspaces returns. Each channel without its own value picks it up. Instructions follow a different rule: a channel's instructions are added to the workspace's.